Which answer belongs to which question? Kwame builds trivia packs for pub quizzes and plans to send all his questions to Claude at once. His workaround idea is to paste a row number into every prompt and hope that the reply repeats it.

The Message Batches API, for asynchronous bulk Messages requests, has a proper label for this: `custom_id`. The Claude Cookbook's batch processing tutorial (October 8, 2024) builds its request list in Python with a list comprehension over `enumerate(questions)`, so each request gets its own ID.

```python
questions = [
    "What is a pick and roll in basketball?",
    "Why do leaves change color in autumn?",
]

batch_requests = [
    {
        "custom_id": f"question-{i}",
        "params": {
            "model": "claude-sonnet-5-5",
            "max_tokens": 1024,
            "messages": [{"role": "user", "content": question}],
        },
    }
    for i, question in enumerate(questions)
]
```

Each result of the finished batch carries the label as `result.custom_id`, so Kwame can match `question-0` to his first question and leave the prompts clean.